**One response from our contract-drafting tool can run to roughly 90K tokens. Which current Claude models do I have to cross off?**

Cross off Claude Haiku 4.5. The max output of `claude-haiku-4-5`, meaning the most tokens it can return in one response, is 64K, so 90K is beyond its limit. Every other current Claude model allows up to 128K output tokens: the Fable, Opus and Sonnet models, and Claude Haiku 5.5 (`claude-haiku-5-5`).

Access is a separate check. The three Claude Mythos models also reach 128K output, but they are for verified organizations only. You can read a model's live limit from the Models API with the Python SDK:

```python
m = client.models.retrieve("claude-haiku-5-5")
m.max_tokens  # max output tokens (int)
```